**Another place for a report that won't go through**

Aaliyah, a data analyst, has tried four times to submit a report from Claude Code's `/feedback` dialog. Each attempt ends in `Couldn't send feedback` with no reason given. She considers pasting her entire session, SQL queries included, somewhere Anthropic will see it.

There is a fallback: she can file the report at github.com/anthropics/claude-code/issues. It fits when sending keeps failing with `(request timed out)`, `(couldn't reach the service)`, `(server returned <status>)`, or no stated reason at all, which is her case.

Pasting the whole session would be a mistake, though. Issues in that repository are public, so code, transcripts, and anything else confidential must stay out. Aaliyah describes in her own words what she did and what Claude Code did in response, and omits the queries and the conversation log.